# Code review: a proposed CLAUDE.md change

A teammate opened a pull request that adds four lines to the project's CLAUDE.md, the file that guides Claude in Claude Code.

```
Follow best practices for API routes.
Don't use default exports.
IMPORTANT: YOU MUST obey the export rule.
Never push to main.
```

**Line 1: too vague.** Most rules fail for this reason. Nobody can look at a result and say whether "best practices" were followed, and a rule that we cannot check is one Claude cannot check either. State something specific that the output visibly meets or misses.

**Line 2: a ban with no alternative.** The rule says what to avoid and leaves open what to write instead. Naming the replacement removes the room for misinterpretation.

**Line 3: remove the shouting.** Words like "IMPORTANT" and "YOU MUST" rarely rescue a rule that Claude keeps missing. Current models follow a plainly worded line, and stacking emphasis mostly causes Claude to over-apply the rule. If the export rule is getting lost, shorten the file.

**Line 4: wrong mechanism.** This is a hard rule, and Claude respects a CLAUDE.md line only most of the time. Move it to a pre-tool-use hook, code that runs ahead of Claude's action and can block it, so that an attempted push to main is stopped. CLAUDE.md is for softer conventions.

Requested version:

```
Put new API routes in src/api/handlers, one per file.
Use named exports, not default exports.
```

The first line gives a location and a count that a reviewer can verify at a glance. The second tells Claude which export style to use.